A developer's online-store assistant uses the Claude API to compose long product updates as the input to a user-defined tool. To look responsive, she shows the input while Claude writes it and pushes each finished-looking piece straight to the live catalog. One day the JSON parser throws an error halfway through an update.

She is using eager input streaming, also called fine-grained tool streaming, which delivers a tool's input while the model is still writing it. With this feature the input can arrive as invalid JSON, and the application must account for that before running the tool.

Two changes follow. The code that runs the tool has to handle a malformed input instead of assuming it will parse. Anything shown early should also be limited to actions that can be undone, such as filling a draft preview. Changes that shoppers act on, like a live price, wait until the tool runs.